Two Prometheus counters cover startup errors on a Claude Code self-hosted runner, the process that runs cloud sessions on your machines in the Team and Enterprise public beta. Every execution of a `SessionStart` hook that reports an error outcome adds one to `claude_code_self_hosted_runner_session_start_hook_errors_total`. A session that never gets as far as init, because the checkout hook failed, git prep went wrong, a token had an issue, or the child process crashed early, is counted in `claude_code_self_hosted_runner_session_init_errors_total`.